**An example `autoModeRules` value**

In Claude Desktop on 3P, `autoModeRules` configures the Auto mode safety classifier. This value describes an internal service, adds one allow rule and adds one block rule:

```json
{
  "autoModeRules": {
    "environment": [
      "$defaults",
      "Key internal services: the ticket tracker at tickets.example.corp"
    ],
    "allow": [
      "$defaults",
      "Creating and updating tickets in the ticket tracker is allowed: routine support work"
    ],
    "hard_deny": [
      "$defaults",
      "Never publish a package"
    ]
  }
}
```

Each list opens with `"$defaults"`, which keeps the built-in rules. An `environment`, `allow`, or `hard_deny` list that omits it can replace them.